An architecture firm wants Claude Enterprise to reach its project-archive MCP server, and its operations team insists that the signing key never sit on the Docker Compose host. They also hope to issue from the certificate authority (CA) that serves the rest of the company.

The MCP tunnel option "your own server certificate" keeps the CA key out of the deployment. Under it, the deployment runs no setup component and no renewal job, so the team renews the proxy's server certificate itself before it expires.

The company-wide CA is the wrong choice, and the firm should dedicate a CA to the tunnel. Anyone holding a connect token, the token the tunnel client uses, can impersonate the proxy if they can obtain a certificate for the tunnel domain from that CA.